There are two ways to give the Anthropic SDK a bearer token for Claude on Amazon Bedrock's `bedrock-runtime` endpoint, where the token stands in for AWS credentials. Code can pass it straight to the SDK client. To keep it out of code, store it in the environment under the name `AWS_BEARER_TOKEN_BEDROCK`, which the SDK checks while resolving credentials from the environment.